A permanent link between two organizations results from splitting internal and customer traffic in the Verification Portal, whether the portal creates the **Internal use** organization (team-only use of Claude) or links one. After the split, internal traffic moves to that organization. The situation arises while getting Enterprise Frontier Safeguards (beta) on Claude Platform, when one organization serves your team and also people outside your business. For that original organization, the answer to select is **Customer use**.